**I'm building slides with the Desert Rose theme from the theme-factory skill, and I've been treating Clay as the main color with Dusty Rose as a small accent. Have I got that right?**

The roles are the other way around. In the Desert Rose theme of the theme-factory skill, part of Anthropic's anthropics/skills repository, Dusty Rose (`#d4a5a5`) is labeled the "soft primary color," while Clay (`#b87d6d`) is labeled the "earthy accent." To follow the theme as `desert-rose.md` defines it, your slides should lead with Dusty Rose and bring in Clay as the accent color.